A director opens a review report that lists only font and wording comments. He cannot tell whether the figures were checked and passed or were never checked at all. The ib-check-deck skill, a deck quality checker in the Pitch Agent plugin of Anthropic's anthropics/financial-services repository, removes that doubt. It tells Claude to lead the report with critical findings, meaning number mismatches, factual errors and data contradicting the narrative, which block client delivery. When there are no critical findings, Claude is told to say so explicitly. The skill's reasoning is that "no number inconsistencies found" is a finding, not an absence of one.